Resources of a Managed Agents session come back from the Claude API ordered by their `created_at` value. They arrive in an array whose elements have the type `BetaManagedAgentsSessionResource`, and that array is the `data` field. Beside it sits a second field that is optional and holds either a cursor string or null, named `next_page`. Together these two fields make up what the beta List Session Resources endpoint returns.